**I've always assumed the SDK is a cut-down version of Claude Code. If I move my workflow into Python, what do I give up?**

That assumption doesn't match how the Claude Cookbook describes it. Its tutorial "The chief of staff agent" (September 12, 2025) says the Claude Agent SDK brings feature parity with Claude Code and lets a developer use all of Claude Code's capabilities in a programmatic, headless manner, meaning your code drives the agent. The tutorial's prose calls it the "Claude Code SDK", while its Python code imports from `claude_agent_sdk`, so both names there refer to the same SDK. Developers who already know Claude Code will recognize the features the tutorial demonstrates, such as CLAUDE.md memory files and the Bash tool.